**Step 4 of the math-olympiad skill: adversarial verification**

Adversarial verification is step 4 of the math-olympiad skill in anthropics/claude-plugins-official. Each cleaned solution, meaning a solver's final argument with the reasoning trace removed, goes to a fresh verifier agent. That agent sees only the problem statement and the cleaned solution, and it uses no tools. Its job is to attack the proof rather than grade it. The verifier prompts are loaded from `references/adversarial_prompts.md`, and the full list of failure patterns is in `references/verifier_patterns.md`.